Suppose a help-desk assistant answers from a company's own manuals and must say which manual each statement came from. The goal is attribution like that given to web search results, but pointing at the company's documents, under the titles and sources that the company assigns. In the Claude Messages API, that is the job of search result content blocks, written with `"type": "search_result"`. They serve Retrieval-Augmented Generation (RAG) applications: once citations are switched on, a supported model such as claude-sonnet-5-6 returns citations that carry the source and title the developer put on each block.